`anthropic.Anthropic()` with empty parentheses is the preferred constructor for local development with the Python SDK, including work on Claude Managed Agents. It resolves credentials from the environment: `ANTHROPIC_API_KEY`, `ANTHROPIC_AUTH_TOKEN`, or an `ant auth login` profile. Keys should not be hardcoded. The explicit form is reserved for cases where a specific key has to be injected.

```python
import anthropic

client = anthropic.Anthropic()                        # preferred locally
client = anthropic.Anthropic(api_key="your-api-key")  # only to inject a specific key
```